The finance department of a regional bank runs locked-down Windows PCs. Their administrator deploys a PowerShell script that should put a spending note above the Claude message box, but the note never shows. In `main.log`, in the logs directory on a user's PC, his search for `sessionStatusLine` finds `ended with exit code` and the code 1.

This concerns the status line in Claude Desktop on third-party (3P), which disappears for any exit code other than 0. On Windows, a `.ps1` script that an execution policy blocks ends with code 1, so policy is a cause to check. If Group Policy allows only signed scripts, he signs the `.ps1` with a certificate that each device trusts and adds that certificate to each device's Trusted Publishers store. If Group Policy turns scripts off, he uses a `.cmd` or `.exe` file instead. He restarts Claude Desktop after the fix.